Outgoing Claude API requests can lack a `traceparent` header, or another layer may already be adding it. The first case comes down to registration: the Anthropic SDK writes trace context headers with the application's OpenTelemetry propagator, so registering the W3C trace context propagator makes the header appear. In the second case, HTTP client instrumentation is sending the headers itself, and the SDK can stop sending its own. SDK spans are still emitted afterward. Every SDK except C# offers this switch, which is named `propagation`. A Python client turns it off like this:

```python
from anthropic import Anthropic

client = Anthropic(open_telemetry={"propagation": False})
```